**What can't the Campaign Monitor connector for Claude do?**

Sending and scheduling are off the table: the Campaign Monitor connector for Claude can't send or schedule campaigns. It can't change subscribers or billing either, and it can't export subscriber data. Its view is also bounded by yours, since it only sees what you can already see in Campaign Monitor. In practice, it can report on sent campaigns, audit a draft, save a segment once you approve it and save a new email as a draft, but you review and send that draft in Campaign Monitor yourself.